An advisor who wants to see how a `/pre-meeting` client review prep document closes can look at a fictional example in Anthropic's Claude for Financial Advisors plugin. Its last three headings are a proposed agenda (numbered 6), talking points with anticipated questions (7) and a draft of action items (8). The household in it, the Millers, is invented, and nothing in it was pulled from, or should ever be written to, a connected tool. This example is `miller-demo.md`, kept at `skills/onboarding/references/miller-demo.md` among the onboarding skill's reference files.